An engineer at a recipe-planning startup is asked to make the company's service usable from inside Claude, and he isn't sure what form an outside company's add-on is supposed to take. The answer is a plugin. In its announcement of September 25, 2026, Anthropic described plugins as the main way for third-party developers to build extensions for Claude. A plugin is a package, and it can hold two kinds of building block: MCP connectors and Agent Skills. The engineer doesn't need both. His plugin may contain only connectors, only skills, or a combination of the two. After building it, he would submit it through Anthropic's directory submission portal, and approval gets it listed in the Claude directory.